**`processed_at` on Managed Agents events**

`processed_at` is a timestamp included on every event in a Claude Managed Agents (beta) session's history. It is set when the event finishes processing. Java and PHP spell the field `processedAt`, while C# and Go spell it `ProcessedAt`. An event that you sent has no timestamp yet while it waits in the queue behind earlier events. That empty value is `null`, which appears as `None` in Python and Rust, `nil` in Ruby, `Optional.empty()` in Java and `time.Time{}` in Go.